# Organization roles in Claude Enterprise and what the Admin API can do with them

A member of a Claude Enterprise organization always has one organization role, never several. When the Admin API returns a member, the role is one of these:

| Role | Who holds it | Assignable through the API |
| --- | --- | --- |
| `user` | A standard member | Yes |
| `managed` | A member whose permissions are granted by the custom roles on their groups | Yes |
| `owner` | An organization owner | No |
| `membership_admin` | A member who can manage the organization's members | No |
| `primary_owner` | The single primary owner | No |

Reading covers all five values, while writing covers two. Both when creating an invite and when updating a role, the API accepts only `user` and `managed`. The other three are administrative roles. They are assigned in claude.ai organization settings, and the API can neither modify nor remove a member who holds one.

The `managed` role ties a member to role-based access control, abbreviated `rbac` in endpoint paths and scope names. Groups are the link: they connect members to custom roles. Since a managed member's permissions flow from the custom roles attached to those groups, assigning `managed` needs a key with `write:rbac_groups` as well as `write:members`.

Groups are wider in reach than a single organization. They belong to the parent organization and to every organization beneath it. A key created for one organization may still hold `read:rbac_groups` and `write:rbac_groups`, and it reaches the groups available to that organization. A key that works across all organizations reaches every group.